**What the attorney sees once a batch has been reviewed**

Four numbers and a list tell an attorney how a batch of investigation documents was handled.

```
Document review complete.
Reviewed: [N] documents
Surfaced: [N] as potentially significant
Logged as reviewed / nothing significant: [N]
New evidentiary gaps identified: [N]

Surfaced items:
[list with one-line description and which pull criterion triggered]
```

The totals cover what was reviewed, what was pulled as potentially significant, what was set aside, and how many new gaps emerged. Every pulled item comes with a short description and the criterion behind it. Claude is instructed to produce this report by the internal-investigation skill in the employment-legal plugin of Anthropic's claude-for-legal repository.